# Decision guide: browser, memory or text editor, and which identifier to write

The Claude API beta Messages endpoint (POST `/v1/messages`) identifies these three kinds of tool in different ways. Start from the need, then pick the identifier.

**The task is to inspect a web page.** Declare the browser toolset, `browser_toolset_20260801`, a single nameless entry for the browser tool family. Its members can be overridden one by one in the `configs` object. For page content, the keys are `read_page`, `get_page_text` and `find`. For console and network inspection, use `read_console` and `read_network`. The visual members are `screenshot` and `zoom`.

**The task is to operate a web page.** The same toolset applies. Keyboard overrides go under `key`, `hold_key` and `type`, while forms and uploads use `form_input` and `file_upload`. Scrolling has two keys, `scroll` and `scroll_to`. The members `wait` and `javascript_exec` take overrides as well.

**The task calls for the memory tool.** Write `type: "memory_20250818"` with `name: "memory"`. The model calls it as `memory`, and `tool_use` blocks show that name.

**The task calls for the text editor tool, version `text_editor_20241022`.** Here the name differs from the type's prefix. It is `str_replace_editor`, both when the model calls the tool and in `tool_use` blocks.

| Need | `type` | `name` |
|---|---|---|
| Browser tool family | `browser_toolset_20260801` | none |
| Memory | `memory_20250818` | `memory` |
| Text editor | `text_editor_20241022` | `str_replace_editor` |

```json
[
  {"type": "browser_toolset_20260801"},
  {"type": "memory_20250818", "name": "memory"},
  {"type": "text_editor_20241022", "name": "str_replace_editor"}
]
```